**Q: We count every `invalid_grant` on a Sign in with Claude refresh as "user unlinked our app" on our churn dashboard. Is that accurate?**

No, that count can include users who never unlinked. An expired refresh token gets the same `invalid_grant` error as an unlinked app, and so does a replaced one. Replacement happens, for example, when the user signs in again with offline access (the approval that lets your app keep its access), which ends the earlier tokens. That is why you should store only the user's newest refresh token. Clicking **Log out of all devices** on claude.ai is another possible cause.

For all of these, the response in the Sign in with Claude beta is the same: treat the user as signed out and send them to sign in again with offline access.